**Q: First week with Claude on Google Cloud. What does a full, working "update my agent" request look like in curl?**

Here is Update Agent, from the Claude Managed Agents beta, on Google Cloud (Anthropic managed):

```bash
curl https://claude.googleapis.com/v1/projects/$ANTHROPIC_GOOGLE_CLOUD_PROJECT/locations/global/workspaces/$ANTHROPIC_GOOGLE_CLOUD_WORKSPACE_ID/invoke/v1/agents/$AGENT_ID \
    -H 'Content-Type: application/json' \
    -H 'anthropic-version: 2026-10-21' \
    -H 'anthropic-beta: managed-agents-2026-04-01' \
    -H "Authorization: Bearer $(gcloud auth application-default print-access-token)" \
    -d '{"description": "updated", "version": 1}'
```

Set the project, workspace ID and agent ID variables first, since all three go into the URL. The `gcloud` command supplies the access token. This body sets a new description and preserves the fields it omits. The `version` value must match the agent's current version or the request fails; leave it out to update unconditionally.